Each object listed in `input_examples`, the optional field that gives Claude example inputs for a tool, adds input tokens to a Claude API request. How many depends on the shape of the example. One containing nested objects adds about 200 tokens, and one made of a few flat values adds about 100. The cost is per example, so three flat examples on a `get_weather` tool come to about 300 input tokens.